Two freelancers compare projects over lunch. Diego wrapped another company's calendar API so Claude can use it, though he has no control over that API. Wen bundled a plugin that connects to a Connector someone else built, which is already approved in Anthropic's Software Directory. Both want to be listed.

The Anthropic Software Directory Policy treats them differently. Developers must verify that they own or control any API endpoint, domain, or user interface their Software connects to, plus any external resources it retrieves or renders. Diego's Model Context Protocol (MCP) server points at an endpoint he neither owns nor controls, so he cannot provide that verification.

Plugins are the exception: a plugin may connect to any Connector approved in the Software Directory. Wen's plugin fits the exception because the Connector it uses has that approval.